Running each tool that Claude requests, returning its result and maintaining the message history are all jobs for your own code when you build on the Claude API in Rust. That approach is called the manual loop. Developers in other languages pick it when they need human-in-the-loop approval, custom logging or conditional execution. Rust developers use it for tool use in general, because their SDK doesn't include the beta tool runner that automates this work elsewhere.